The `thinking` field, when omitted from a Messages API request, has a different effect depending on the model. On Claude Sonnet 4.6, Claude Sonnet 4.5, Claude Sonnet 4, and Claude Haiku 4.5, such a request runs without thinking. On Claude Sonnet 5.6, the same request runs with thinking, and no error is returned. The C# and Go SDKs call this field `Thinking`.